Rate limiting for Claude in Microsoft Foundry is managed with Azure's monitoring tools, because Foundry responses leave out Anthropic's standard header data on limits, remaining amounts and resets. The omission covers the token group (`anthropic-ratelimit-tokens-limit`, `anthropic-ratelimit-tokens-remaining`, `anthropic-ratelimit-tokens-reset`), the input token group (`anthropic-ratelimit-input-tokens-limit`, `anthropic-ratelimit-input-tokens-remaining`, `anthropic-ratelimit-input-tokens-reset`) and the output token group (`anthropic-ratelimit-output-tokens-limit`, `anthropic-ratelimit-output-tokens-remaining`, `anthropic-ratelimit-output-tokens-reset`). A dashboard or scheduler built on those nine headers needs another input when pointed at Foundry.